**For a Zoom Meeting SDK app on Windows, the third-party libraries come from NuGet, right?**

Not in the setup that the partner-built Zoom plugin describes. Its Windows Meeting SDK skill, in Anthropic's knowledge-work-plugins repository, manages dependencies with vcpkg, cloned from Microsoft's GitHub repository. You clone vcpkg into `C:\vcpkg`, bootstrap it, integrate it, and then install two packages, jsoncpp and curl, both for `x64-windows`:

```powershell
git clone https://github.com/Microsoft/vcpkg.git C:\vcpkg
cd C:\vcpkg
.\bootstrap-vcpkg.bat
.\vcpkg integrate install

.\vcpkg install jsoncpp:x64-windows
.\vcpkg install curl:x64-windows
```

The skill's Visual Studio include paths point into `C:\vcpkg\packages`, so they match this clone location.